**Issue links missing from very long Claude Code replies**

*I asked Claude for a huge write-up of our backlog, and none of the `owner/repo#123` references were clickable. In shorter answers they always are. Did something break in my terminal halfway through?*

Probably not. Reply length is one of the conditions for issue links. Claude Code keeps issue references as plain text in any reply longer than about 1,000 lines or 100,000 characters. That applies to every reference in the reply, including ones written in the two-part `owner/repo#123` form that would be linked in a shorter message.

If you want to click through the issues, ask Claude to break the write-up into smaller replies that each stay under those limits, and to keep the references out of code spans and code blocks, where they also remain plain text.